Renaming a memory in a Claude Managed Agents memory store (public beta) is logged the same way as editing its text: a `memories.update` touching `path`, `content`, or both leaves a snapshot marked `"modified"`. Writing to a new path with `memories.create` leaves one marked `"created"`, and removing the file with `memories.delete` leaves one marked `"deleted"`. These snapshots are memory versions, and the label sits in their `operation` field. This Python SDK rename yields a `"modified"` version:

```python
client.beta.memory_stores.memories.update(
    mem.id,
    memory_store_id=store.id,
    path="/archive/2026_q1_formatting.md",
)
```